Keyless login keeps failing for a car-wash booking assistant, and its developer cannot tell whether her application code or her identity token is at fault. She wants to try the swap by hand, with the SDK out of the picture.

The swap is the Workload Identity Federation token exchange, and it is a plain HTTP request to the Claude API:

```
POST /v1/oauth/token
```

The request carries the JWT issued by her identity provider and uses the `jwt-bearer` grant defined in RFC 7523. The response follows RFC 6749 §5.1, and a successful exchange returns a short-lived Anthropic access token.

In normal operation the Anthropic SDK makes this call and repeats it before the token expires. Sending the underlying request directly suits two cases: debugging like hers, and workloads written in a language without SDK support.